A brewery-inventory assistant has a C# back office and a Rust gateway. After a distributor's eligibility is switched off, both teams want to confirm that the change landed and to know when a delay stops being normal.

The check on Claude Platform is to retrieve the user profile and read the Enterprise Frontier Safeguards (EFS) status. The field is `programs.efs`, spelled `Programs.Efs` in C# and Go. It usually clears within seconds of removing the eligibility mark. The C# team looks for `null` and the Rust team for `None`. Python also shows `None`, Ruby shows `nil`, and Java shows `Optional.empty()`. A value that persists after 10 minutes means some features might still be in effect, and the team should contact its Anthropic account team. The field can also keep or regain a value if Anthropic approved the distributor's own application.